**Does adding tools drop my own system instructions?**

No. A user-specified system prompt is kept and becomes one part of a larger prompt that the Claude API builds for calls with the `tools` parameter. The JSON Schema tool definitions precede your text, and the tool configuration follows it. Together the parts direct the model to use the specified tools and give the context required for them to work properly. This combined, API-generated text is known as the tool use system prompt.